# Monitoring regulators with no research budget

The only lawyer at a small nonprofit wants to track new federal rules but has no money for subscriptions. She assumes a legal monitoring tool will need a paid account before it does anything useful.

The reg-feed-watcher skill, in the regulatory-legal plugin of Anthropic's claude-for-legal repository, does not require TR or CourtListener. Its stated position: "Free feeds are the baseline; paid feeds add depth."

The skill pulls from feed tiers. Every installation has Tier 1, the free feeds that are always active, which include the Federal Register API and any direct regulator RSS feeds listed in the plugin's CLAUDE.md. Tiers 2 and 3 are additive, used when configured and skipped otherwise. She can run the check on free feeds alone, and an organization that does have paid feeds gets extra depth on top of that baseline.